**Worked example: turning on context editing in the Claude Python SDK**

Suppose a Python application should call `claude-opus-5-6` with context editing, a Claude API feature that is in beta. A beta feature is enabled by sending its exact name with the request, and the name for context editing is `context-management-2025-06-27`.

```python
client = Anthropic()

response = client.beta.messages.create(
    model="claude-opus-5-6",
    max_tokens=1024,
    messages=[{"role": "user", "content": "Hello, Claude"}],
    betas=["context-management-2025-06-27"],
)

print(response.content)
```

Two parts of this call concern the beta. First, the method is reached through `client.beta`, the namespace that the SDK provides for requests with beta features enabled. Second, the name goes into the `betas` list. No header is written by hand, since the SDK turns that list into the `anthropic-beta` HTTP header.

Adding another beta means adding another list element. With placeholder names, the Python form is `betas=["feature1", "feature2"]`.

A team porting this call to another language changes the spelling of both parts:

| Language | Namespace | Two betas |
| --- | --- | --- |
| C# | `client.Beta` | `Betas = ["feature1", "feature2"]` |
| Go | `client.Beta` | `Betas: []anthropic.AnthropicBeta{"feature1", "feature2"}` |
| Java | `client.beta()` | `.addBeta("feature1").addBeta("feature2")` |
| Rust | `client.beta()` | `.betas(["feature1", "feature2"])` |
| PHP | `$client->beta` | `betas: ['feature1', 'feature2']` |
| TypeScript, Ruby | `client.beta` | `betas: ["feature1", "feature2"]` |

Rust also has `.add_beta()` for passing a beta name.